**Handling parallel work, thin reports and failed workers**

A research team of agents has to cope with three situations: independent sub-questions that can proceed at once, findings that don't settle the question, and workers that hit a rate limit or timeout. The Claude Cookbook orchestrator-pattern notebook answers each with an instruction to its Claude Managed Agents (beta) orchestrator. Spawn parallel workers using the server-provided `create_agent` tool, follow up on incomplete findings using `send_to_agent`, and hand a failed sub-question to a new worker. It also has to hold off on conclusions until all reports are in. These rules live in the `system` prompt of the `search-orchestrator` agent.